**When the pieces number in the hundreds**

A roster of subagents lets a Claude Managed Agents (beta) coordinator delegate independent tasks, but a job covering hundreds of documents is served better by a workflow run. For that reason, any agent built for divisible work should be able to start a run, and its `system` prompt should include a sentence stating when to do so. The capability is called dynamic workflows, enabled in the agent's `multiagent` block, shown here as a Python SDK argument:

```python
multiagent={
    "type": "multiagent_20261001",
    "subagents": {"type": "enabled", "predefined_agents": [{"type": "self"}]},
    "workflows": {"type": "enabled"},
}
```